The consent screen that Google might show, asking you to allow the Claude Console, has a narrow reach in Claude Models on Google Cloud (Anthropic managed). It applies to the Claude Console alone. API and SDK calls made from your own code fall outside it. There is also an exception among Console users: anyone who signs in with Workforce Identity Federation doesn't get the screen.